**Worked Example: A Blank Zoom Meeting Window**

Suppose a developer embeds a Zoom meeting in a web page with the Zoom Meeting SDK, and the meeting area stays black. The Meeting SDK runbook in the partner-built Zoom plugin (part of Anthropic's knowledge-work-plugins repository) has a decision tree entry for this symptom. For a black or blank UI it names three things to check: CSS and z-index, a mismatch of integration mode, and the hygiene of the join payload's fields.

The developer starts with styling. The runbook's browser prerequisites say to avoid global CSS resets that break Zoom UI layouts, and to make sure that page overlays or z-index values (the CSS stacking order) do not hide the meeting container. The same list covers cross-origin isolation: if the app uses advanced media features, the COOP/COEP setup should be validated when it is required.

Next comes the mode. The web Meeting SDK offers Web Client View, which uses the CDN/global `ZoomMtg`, and Web Component View, which uses the npm `ZoomMtgEmbedded`. The developer confirms which one the page is built on and looks for calls that belong to the other, because the runbook says that APIs from the two modes should not be mixed.

The join payload is the last item. The developer passes only valid values, leaves out optional fields that are undefined, and normalizes the meeting number to a string of digits. Since this is a rendering problem, one more instruction from the runbook applies: test with safer default view settings.